Before the legal team at a logistics company adds anything to Claude, the IT administrator writes a short inventory entry: what the add-on contains and which outside address it talks to. The team has asked for a tool that drafts requests to law firms and compares their proposals, so she needs those details for it.

The tool is Lumnia, a plugin in the Claude marketplace, and its listing names two included components. The first is a connector called Lumnia, which connects to `mcp.lumnia.com`. That host is the address for her inventory. The second is `lumnia-requests`, described as being for use when a user wants outside legal help or asks about their Lumnia requests (RFPs). Her entry thus has two lines: the Lumnia connector with `mcp.lumnia.com`, and `lumnia-requests`.